**Q: Slow Power BI report. I assume the Automations.app plugin's performance skill only looks at DAX?**

DAX, the Power BI formula language, is only one of four places it considers. The `power-bi-performance-diagnostics` skill in Power BI Skills - Automations.app, a plugin in the Claude marketplace, is for diagnosing Power BI report slowness with Performance Analyzer. The listing says the skill distinguishes four types of bottleneck: visual, DAX, model and source. In other words, its purpose is to work out whether a report is slow because of a visual, a DAX calculation, the model, or the data source. Drafting and debugging DAX measures is listed under a different skill in the plugin, `power-bi-dax-measures`.